`RATE_LIMIT_EXCEEDED` is Canva's too-many-requests error, and the canva-creator skill in Anthropic's small-business plugin handles it in two steps. The first hit in a session counts as a transient spike, so Claude waits 60 seconds and retries that one candidate design. A second hit in the same session, or any `quota_exceeded` or daily-cap error, means Claude stops without retrying and reports progress. It then asks the owner whether to (a) drop to 1 candidate per remaining row, (b) pause and resume in 60 minutes, or (c) stop and move to captions with what is already generated.